# Questions before building on the TypeScript upload sample for Claude connectors

Anthropic provides a TypeScript sample, run with `@modelcontextprotocol/server` 2.4.0, for MCP servers that receive files from Claude through the experimental extension `io.modelcontextprotocol/files`.

**Does the sample run as it stands?**
No. It calls names that you define above it: `listTools`, `createTarget`, `secondCall`, and the `signIn` middleware. `createTarget` has to return a signed URL and `requestState`, a string that Claude sends back unchanged on the upload's second call. The Python sample names the three functions `list_tools`, `create_target`, and `second_call`.

**What does it already do?**
It advertises the extension, requires sign-in, reads what a call declares, and answers an upload's first call.

**Will it stop a user who is over quota or sends the wrong file type?**
It will not. Checks of permissions, quota, type, and size are left out, as are empty files and the rest of your tools.

**What happens when one of my functions throws?**
A `ProtocolError` is rethrown. Any other error becomes a `complete` result with `isError: true` and the generic text "The tool failed. It might have done part of its work." If you add logging, record the error's type only, since its text can contain a URL.

**How does a request get to the handler?**
Through Express, in this order:

```ts
app.use(hostHeaderValidation(HOSTS), originValidation(HOSTS));
app.use("/mcp", signIn);
const handler = toNodeHandler(createMcpHandler(makeServer, { responseMode: "json" }));
app.all("/mcp", (req, res) => handler(req, res, req.body));
```

`HOSTS` is a list such as `["mcp.example.com"]`, and `makeServer` is the function that builds the low-level `Server`. The two validators are imported from `@modelcontextprotocol/express`, `toNodeHandler` from `@modelcontextprotocol/node`, and `createMcpHandler` from `@modelcontextprotocol/server`.